# How to validate and verify Zoom webhooks in Express

This procedure follows the webhook example in "Meeting Details with Event Subscription", a use case of the partner-built Zoom plugin in anthropics/knowledge-work-plugins. Both checks rely on HMAC-SHA256, a hash keyed with the app's webhook secret, and both come before any meeting event is handled.

**1. Answer the URL validation challenge first.** New webhook subscriptions require this challenge, which arrives with the event name `endpoint.url_validation`. Hash the supplied token and return it alongside the original:

```javascript
const hashForValidation = crypto
  .createHmac('sha256', webhookSecret)
  .update(req.body.payload.plainToken)
  .digest('hex');

return res.json({
  plainToken: req.body.payload.plainToken,
  encryptedToken: hashForValidation
});
```

**2. Verify the signature on all other requests.** Read the `x-zm-signature` and `x-zm-request-timestamp` headers, rebuild the signed string, hash it, put `v0=` in front of the hex digest, and compare:

```javascript
const signature = req.headers['x-zm-signature'];
const timestamp = req.headers['x-zm-request-timestamp'];
const payload = `v0:${timestamp}:${JSON.stringify(req.body)}`;

const expectedSignature = `v0=${crypto
  .createHmac('sha256', webhookSecret)
  .update(payload)
  .digest('hex')}`;

return signature === expectedSignature;
```

The signed string separates its parts with colons and starts with `v0:`, while the expected signature starts with `v0=`.

**3. Reject mismatches.** If the two values differ, the example logs `Invalid webhook signature` and stops with `res.status(401).send('Invalid signature')`.

**4. Dispatch the event last.** Once the challenge has been ruled out and the signature accepted, pass the meeting event to its handler. Because the validation branch returns immediately, a challenge request in this example is answered without going through the signature comparison.